**Surely there's some setting to make Shift+Enter add a newline for Claude Code in PyCharm's terminal?**

Shift+Enter for a newline is not available there. Claude Code doesn't support it in JetBrains IDEs such as PyCharm and Android Studio, and the same holds for gnome-terminal and for Windows Terminal before version 1.25.

In those terminals, add a line break with Ctrl+J, or type `\` and then press Enter. Both work everywhere with no setup and leave your message unsent. Windows Terminal users have one more route: from version 1.25 onward, Shift+Enter inserts a newline in Claude Code without any setup.